**Export entries with no response status**

A platform engineer wrote a script that counts failed requests in the hourly JSON files downloaded from the **Network events** tab of the Claude Tag **Activity** page. Many entries have no response status, and his script treats them as broken records.

His company runs a self-hosted Agent Proxy, and that explains the gap. The export covers outbound requests that Claude made through Agent Proxy. For a request that a self-hosted Agent Proxy forwards itself, the entry records Anthropic's answer to the proxy. It does not record that the proxy sent the request, and so it carries no response status.

The script should accept these entries as normal and should not count them as proof that a request was sent. To learn whether the request reached a connected service, the engineer checks that service's audit log alongside the best-effort export.